**Quick check before I open a pull request: `@anthropic-ai/sdk` is already in our `package.json`. Is that everything `mcpTools` needs?**

You need one more package. In TypeScript, Anthropic's client-side MCP helpers such as `mcpTools(tools, mcpClient)` work alongside the Model Context Protocol (MCP) SDK, so both SDKs have to be installed:

```bash
npm install @anthropic-ai/sdk @modelcontextprotocol/sdk
```

The two have separate jobs. `@modelcontextprotocol/sdk` is the TypeScript MCP SDK, which you use to manage your own connection to an MCP server. `@anthropic-ai/sdk` calls the Claude API and provides the helper functions that convert MCP types into Claude API types, which saves you from writing that conversion code.